**Confirming eligibility before a binder design run**

Before any protein design starts, a user checks in Claude Code that the session is on the right organisation by running `/status`, then switches to the program's model with `/model <id>`. Those two commands sit alongside four requirements: a declared use case that covers the work, the program's model visible in the model selector, membership of the group holding the grant, and organisational approval under the program. These are the access prerequisites of Binder Gauntlet, the de novo miniprotein binder skill (`binder-gauntlet`) published in the `anthropics/life-sciences` GitHub repository.

```
/status
/model <id>
```